A contracts manager at a security firm has two Anthropic documents on her desk and notices that one is more detailed than the other on the same topic. Her firm has been approved to sell a service to clients through Anthropic's Cyber Verification Program (CVP), and she wants to know which text wins.

The detailed document is the Anthropic Cyber Defender Program Requirements, version 1.0, effective November 16, 2026. It applies to organizations approved through CVP to offer managed services or constrained products. It supplements the Anthropic Cyber Defender Partner Addendum and is incorporated by reference under Section 9 of that Addendum. In a conflict, the Addendum controls. There is one exception: the Program Requirements may impose additional or more specific requirements, provided they do not reduce the firm's obligations under the Addendum. So she treats extra detail as binding and resolves true conflicts in the Addendum's favor.